**Question:** Upgraded my OpenTelemetry packages and now my TypeScript app, which traces the Anthropic SDK, crashes with "Named export 'SeverityNumber' not found". Downgrade or migrate?

**Answer:** Either works. The error comes from importing `@opentelemetry/exporter-trace-otlp-http`: starting at version 0.300.0, it requires a more recent `@opentelemetry/api` than `@opentelemetry/sdk-trace-node` permits.

To stay on `@opentelemetry/sdk-trace-node`, pin an older exporter:

```bash
npm install @opentelemetry/exporter-trace-otlp-http@"<0.300"
```

To run the newest exporter, drop `@opentelemetry/sdk-trace-node` in favor of these packages, then register your tracer provider with them before the first SDK call:

```bash
npm install @opentelemetry/api @opentelemetry/sdk-trace @opentelemetry/context-async-hooks @opentelemetry/core
```